The Logo Generator plugin, which draws a vector symbol and wordmark from a brand name and palette, makes a specific statement about its method in its Claude marketplace listing. The wording is: "Brand marks drawn without a generative media model." According to that listing, then, no generative media model is used to produce the marks that Logo Generator draws.